**We don't run an LMS. Is the Claude Academy enrollments endpoint any use to us?**

*I had it filed as an LMS integration and nothing more.*

Showing completed courses in a learning management system is one of three intended uses. The Admin API endpoint, which lists each member's record in each Claude Academy course, also fits when you want to match completed courses with your own list of teams or departments, or to recognize members who earn a badge. It's limited to Claude Enterprise organizations and isn't available to those with HIPAA readiness enabled.

If what you want is only to look at your organization's report, skip the code. **Org reports** in Claude Academy shows it without any programming.